Consolidation week at a community radio station: the developer wants every Claude job on Claude Opus 5.6. The inventory shows a playlist annotator on an Opus model older than Claude Opus 4.1, a show-notes writer on a Sonnet model older than Claude Sonnet 5, and a research agent on Claude Managed Agents. One to-do list won't cover them.

The Claude Opus 5.6 migration guide handles Messages API code, with changes and a checklist for each starting model, selected under **Migrating from**. The station's jobs sort out as follows:

- The playlist annotator uses the Claude Opus 4.1 path, which stands in for all earlier Opus models.
- The show-notes writer first follows the Claude Sonnet migration guide, as does any Sonnet model before Claude Sonnet 5.
- The research agent follows the separate Claude Managed Agents steps for moving an agent to a new model.